**Scope of the MCP notification pattern**

The notification pattern in the Model Context Protocol (MCP) is not limited to tools. A tool list change, reported as `notifications/tools/list_changed` in protocol version 2026-07-28, is one use of it, and the same pattern extends to other MCP primitives. That wider reach enables comprehensive real-time synchronization between MCP clients and MCP servers. A client names the event types it wants in the `notifications` filter of its `subscriptions/listen` request, and the server's acknowledgment omits any notification types it does not support. Delivery is best effort.